**Question: I started the copilot-kit-ag-ui server with a fake API key, posted to the run endpoint and got a 401 in the stream. So my routing is broken?**

No, that 401 is the result you want. When the copilot-kit-ag-ui demo from Anthropic's claude-quickstarts repository runs on stub (placeholder) credentials, a `POST` to `/api/copilotkit/agent/financial-assistant/run` gets as far as the AG-UI adapter and then fails with a 401 returned by Anthropic. The error shows up in the `RUN_ERROR` event of the SSE (server-sent events) stream. The demo's Claude Code skill `verify` treats it as a pass, saying that the 401 "proves the full route-to-SDK path." The request made it from the route through the SDK to Anthropic, which rejected the fake key.